**Q: An MCP server shows up in my session and I can't tell where it was configured. Does the TypeScript Agent SDK say where each one came from?**

It does, starting with Agent SDK v0.3.274. The system initialization message, `SDKSystemMessage`, has an `mcp_servers` array, and every entry carries a `name` and a `status`. An entry can also have an optional `source`, which tells you where that server's definition came from. Its values are the same ones used by the `source` field of the `McpServerStatus` type.

```typescript
if (message.type === "system" && message.subtype === "init") {
  for (const server of message.mcp_servers) {
    console.log(server.name, server.status, server.source);
  }
}
```

Since `source` is optional and needs v0.3.274 or later, handle the case where it is undefined.